**Warnings and notes in the Claude plugin validation report: do I have to clear them before submitting?**

Neither one stops you. When the Claude plugin directory's validation report shows a Warning, you can submit the plugin without fixing that finding. The plugin still has to follow the Anthropic Software Directory Policy, though, and being allowed to submit with a Warning doesn't waive that obligation. A Note is lighter still: it gives you information, and there is nothing to fix. The findings that prevent submission in the developer portal are the ones marked **Blocking**, which require you to fix the problem and validate again.